**Which field holds the workspace's own limit**

The number a Claude API workspace has for a limiter type may come from two places. If an override is stored for the workspace (`source.type` is `workspace`), the override is that number. If not, the organization's figure is used, and it matches `org_limit` exactly. Either way, List Workspace Rate Limits reports the result in one place: the `value` field of the WorkspaceRateLimitValue, which is an item in an entry's `limits` array.